Scheduled tasks created in Dispatch, the retired Claude Cowork beta, behave differently depending on where they live. A task that is still on the user's computer stops running when Dispatch turns off for the account. A task that already moved to the cloud keeps running. Because some tasks may still be active, users should check their scheduled tasks before setting one up again.